**Paired options in the Claude API's Rust SDK, side by side**

Several everyday tasks in the beta `anthropic` crate can be done in two ways, and the two have different results.

| Task | First option | Second option |
|---|---|---|
| Create a client | `Client::from_env()` | `Client::new(key)` |
| Pass `None` to a nullable field | `.or_unset()` | `.or_null()` |
| Read a `list()` call | `.await` | `.auto_pager()` |
| Name a workspace | `.workspace_id("wrkspc_...")` | A default header |

**Clients.** `from_env()` takes no arguments, while `new(key)` accepts a key supplied by the program. Whichever you pick, make one client and share clones of it.

**Missing values.** Both methods come from `anthropic::OptionExt` and are called on the `Option` handed to a setter. With `.or_unset()`, a `None` keeps the field out of the request. With `.or_null()`, a `None` goes out as `null`, and that often clears a stored value.

**Lists.** Awaiting returns one page and stops. To let the SDK fetch the rest, write `.auto_pager()` where `.await` would have been and loop on `try_next().await?`.

**Workspaces.** This choice arises only for a key that isn't scoped to one workspace. The setter goes on each request's params. The header covers every request from a client and is configured through the client builder:

```rust
let client = anthropic::ClientBuilder::from_env()
    .default_header("anthropic-workspace-id", id)
    .build()?;
```

One exception limits the second option: the Admin API refuses `anthropic-workspace-id`.